# Thought experiment: which changes would an Access Transparency log verifier catch?

Suppose you verified your organization's Access Transparency log (beta, read through the Compliance API) on Monday and saved a checkpoint of size 40. A checkpoint is the statement the log's operator signs whenever the log grows, committing to all entries so far through a Merkle tree hash. On Tuesday the log has size 45. The same append-only technique underlies Certificate Transparency and the Go module checksum database.

You have two tools. An inclusion proof places a given event at its position under a checkpoint. A consistency proof establishes that Tuesday's checkpoint is Monday's plus appended entries only.

| Hypothetical case | Outcome |
|---|---|
| Entry 12 was deleted | Verification against Monday's checkpoint fails. |
| Entry 12 was rewritten | It fails. |
| A different history is served on Tuesday | It fails. |
| An event was inserted between entries 12 and 13 | Not possible without failing, since verified history accepts no insertions. |
| Five entries were appended | It passes. This is normal growth. |
| An access was never recorded | The log proves nothing about it. |
| An event described the access inaccurately when committed | The log proves nothing about it. |

The last two rows mark the limit: the log shows that Anthropic's committed record is unchanged, not that it is complete or accurate.

Now remove Monday's checkpoint from the story. You can still check Tuesday's signature, and a signature by a key in Anthropic's published key fingerprints proves the checkpoint came from Anthropic's log. You have nothing to start a consistency proof from, however. The defense against a rewritten history lives in the checkpoints you keep.